**Q: I added the `server-side-fallback-2026-07-01` header to my Claude API calls, so refusals and errors now get rerouted automatically, right? And the Claude calls my tools make are covered too?**

No on each point. With server-side fallback (beta), the header by itself does nothing. A `beta/messages/create` request that lacks the `fallbacks` field never falls back, so you have to send that field as well.

The trigger is also narrow. A refusal from a safety classifier is the only event that starts a fallback, so errors don't cause one.

Finally, `fallbacks` applies to the single request that carries it. If one of your tools makes its own model call, that call doesn't inherit the setting from the outer request.